The same Console page seems to show different controls each time a developer at a shipping-container lessor opens it, and she can't find where the bucket was added. She is setting up Enterprise Frontier Safeguards (EFS, in beta) on Claude Models on Google Cloud (Anthropic managed).

The Data retention page (platform.claude.com/data-controls/retention) has a selector at the top. With **Organization** selected, she adds the bucket and the encryption key. After switching to a particular workspace, she picks the **Enterprise Frontier Safeguards** card, the storage and the key for that workspace.

She also shouldn't count on Cloud Audit Logs to reconstruct what was done here. It doesn't record this page's changes to storage destinations, to the policy for new workspaces, or to a workspace's storage, key, or Anthropic Human Review.